**Server tools, the MCP connector, and programmatic tool calling beside async tools**

Server tools, the MCP connector, and programmatic tool calling can appear in a Claude Messages API request that uses async tools, with limits. Their own calls can't be async, meaning they can't be answered with a `tool_result` whose `status` is `"running"` and completed later. For example, a `tool_use` block whose `caller` field names code execution needs a final result. The `thread` field is likewise supported with async tools only with limits.